`FileMetadata.ExpiresAt` is `null` when a Claude Files API file has no expiry, provided the request went through `client.Files` with no beta header (Anthropic C# SDK 12.41.0 or later). Requests that send the older `files-api-2025-04-14` header behave differently: the expiry field comes back only when an expiry was set. An expiry is set at upload with `ExpiresInSeconds`.

```csharp
// meta is the FileMetadata returned by client.Files.Upload
if (meta.ExpiresAt == null)
{
    Console.WriteLine($"{meta.ID} has no expiry");
}
```